A homework-help service deploys several times a day. After each restart, students in the middle of a session find that the tutor has lost the discussion. The service holds each session in a Python object made with `client.beta.messages.thread(...)` and saves nothing else.

That object is the SDK thread helper for message threads, a Messages API beta that keeps a conversation on the server for a short time. The helper holds the full conversation in memory only while the object exists, and it writes that copy nowhere else. The server side is no backup, since a thread should be expected to expire 5 minutes after the last stored response.

A conversation that must outlive the process needs a copy kept by the service. After a restart, that saved history can go into a new request with `"thread": {"type": "create"}`, `system` and `tools`.